Grace revives a 2023 TypeScript prototype that calls Claude on Amazon Bedrock. She updates its dependencies, and the build fills with errors about missing modules and missing types.

The break dates from version 0.7.0 (2024-01-31) of `@anthropic-ai/bedrock-sdk`. That release restructured Anthropic's TypeScript Bedrock SDK to rely on the main `@anthropic-ai/sdk` package instead of duplicating everything. All subpath imports broke, such as `@anthropic-ai/bedrock-sdk/resources/completions`. Types also stopped being exported through the default import, which affected `AnthropicBedrock.Completion`, `AnthropicBedrock.APIError` and `AnthropicBedrock.HUMAN_PROMPT`.

Grace fixes it by replacing `@anthropic-ai/bedrock-sdk` with `@anthropic-ai/sdk` in those imports:

```diff
- import AnthropicBedrock from '@anthropic-ai/bedrock-sdk';
+ import Anthropic from '@anthropic-ai/sdk';

- type Completion = AnthropicBedrock.Completion;
+ type Completion = Anthropic.Completion;
```